# Design note: a subagent task tree on the TypeScript Claude Agent SDK

**Goal.** Show every subagent and background task of a session as a tree, with each subagent's messages under it. The design needs version 0.3.292 of the TypeScript Claude Agent SDK, and 0.3.293 for one label.

**Node key.** Each node is keyed on `task_id`. Version 0.3.292 added `agent_id` to the `assistant` and `user` messages that a subagent produces. Its value equals the `task_id` on that subagent's task events and does not change when the subagent is resumed, so messages attach to their node by direct lookup.

**Edges.** `parent_task_id`, added in 0.3.292 to `task_started` events and to `background_tasks_changed` entries, names the subagent task that launched a task.

**Runs.** A resumed task has more than one run. The same release put `run_id` on background task events and `origin.runId` on task notifications, which lets the host list runs separately.

**Labels.** Version 0.3.293 added `subagent_type` to `background_tasks_changed` task entries, which removes the need to pair them with `task_started`. The field is optional, so the view needs a fallback label.

**Completion order.** For a finishing background task, 0.3.292 moved `background_tasks_changed` to arrive after that task's `task_updated` and `task_notification`.

**Tool data.** Three more additions in 0.3.292 replace parsing and inference:

- The `ListAgents` tool's `tool_use_result` gained typed `sections` and `notes`.
- SendMessage `tool_use` inputs on assistant messages gained `recipient_kind`, and their top-level `approve` became always a boolean.
- The `ReadNotifications` output gained optional `read_at` (when the tool read the session's queued notifications) and optional `arrived_at` on each notification (when it reached the session).